**Worked example: taking an agent through the loop with MLflow Skills**

Suppose a developer has a Python agent built on LangGraph that sometimes gives wrong answers. She uses MLflow Skills, a Claude marketplace plugin with skills for tracing, evaluating and improving AI agents with MLflow. It supports the full agent improvement loop: instrument → trace → evaluate → iterate → validate.

*Instrument.* She begins with "instrument my agent with MLflow tracing". The plugin offers automatic tracing instrumentation, meaning that it adds to her code the tracing that records the agent's runs. Python is supported, as is TypeScript, and LangGraph is among the popular frameworks covered, along with LangChain, OpenAI, CrewAI and more.

*Trace.* After a bad run, she points to its record and asks, "analyze this trace — why did it fail?" Trace analysis and debugging are included in the plugin for finding the root cause of agent failures.

*Evaluate.* For a systematic view beyond one run, she types "evaluate my agent's response quality". The plugin provides structured agent evaluation using scorers, the measures by which the agent is graded. Both custom and built-in scorers are available.

*Iterate and validate.* With a problem identified, she writes "fix this agent issue". The plugin's fix workflow follows a set order: regression tests are written first, and changes to the agent come after. A regression test is a check that detects whether a problem returns.

Had her project not yet used MLflow, an earlier prompt would have been "set up MLflow for my project".